**Moving forward and backward through chat results**

Paging through the Claude API's List chats compliance endpoint relies on two strings from the latest response, `last_id` and `first_id`. Their format may change without notice, so a client should hand them back as opaque values instead of reading meaning into them. To step forward on `GET /v1/compliance/apps/chats`, send `last_id` in the `after_id` parameter. To step back, send `first_id` in the `before_id` parameter.

```http
GET /v1/compliance/apps/chats?limit=100&after_id={last_id}
```